**Q: I'm a scientist with no idea what to use AI for. Should I just ask Claude straight away?**

Think on your own first. The 5-minute lesson "Come up with starting use cases for AI", in the Claude Academy course AI Fluency for Scientists (beta), has you answer three questions before you open Claude:

1. What takes too long? Think about last week and which parts of your work you wish took less time.
2. What would you do with more time, or with unlimited time?
3. What stays yours? These are parts you want to keep doing yourself, because they need your judgment or because you want to keep your skills sharp.

Your answers fill the matching blanks in prompts in this and later lessons.